# Worked example: an Enterprise developer can't create a scheduled task

Priya wants a nightly Claude Code cloud scheduled task, a research preview feature that runs a saved prompt against her repositories in the cloud. Her Enterprise organization manages access with custom roles.

She submits `/schedule` in her terminal and reads:

```text
/schedule is available with Claude for Enterprise — ask your admin about migrating from API-key access
```

The message puzzles her, since her organization is on Enterprise. Claude Code shows this text when the session is authenticated with a Console API key or an Anthropic profile and feature-flag fetching is enabled. Priya finds `ANTHROPIC_API_KEY` exported in her shell. That variable takes precedence over her claude.ai login, as `ANTHROPIC_AUTH_TOKEN` in the shell or `apiKeyHelper` in `settings.json` would. She removes the key, confirms that the other two aren't set, and notes that she has no profile or federation credential to switch off.

The command remains unavailable. She tries it inside a cloud session next, where `/schedule` answers that it isn't available in that environment; the command never works there.

Had CLI sign-in or the cloud session been the whole cause, `claude.ai/code/routines` would have let her create and manage tasks. That page requires a Pro, Max, Ultra, Team, or Enterprise account, and the organization's settings and roles must allow it. Roles turn out to be Priya's remaining obstacle: none of her custom roles includes the scheduled tasks permission under **Remote sessions**. She asks an Owner, who adds the permission to one of her roles.